**Q: Isn't Rippit really a tool for support teams only? I work in product marketing and figured it wasn't aimed at us.**

It is aimed more widely than support. Rippit's listing on the Claude marketplace names four kinds of teams that use the plugin with Claude: sales, marketing, product and CX (customer experience). According to the listing, these teams use it to catch risk early, identify product bugs impacting key customers, influence roadmap decisions, track competitor moves and understand what customers are saying in their own words. Marketing and product both appear on the list of teams, so your role falls within the audience Rippit describes. These uses are Rippit's own account of how teams work with the plugin.